# Comparing the Three Video Element Types in Zoom's Windows Custom UI

A video element in the Custom UI mode of the Zoom Meeting SDK for Windows is a render slot inside a video container, the surface on which the SDK draws video. The partner-built Zoom plugin in anthropics/knowledge-work-plugins describes three types.

| Type | What it shows | Bound to a user? |
|---|---|---|
| `VideoRenderElement_ACTIVE` | Whoever is currently speaking, followed automatically | No subscription needed |
| `VideoRenderElement_NORMAL` | One specific participant | Must call `Subscribe(userId)` |
| `VideoRenderElement_PREVIEW` | The local camera, before joining | Shows the local preview |

The preview element serves pre-meeting camera setup. The other two differ in how their content is chosen and in the calls that follow creation.

For the active speaker element, the SDK picks the subject. The app casts the new element to `IActiveVideoRenderElement*`, positions it, shows it and calls `Start()` to begin; `Stop()` pauses it.

```cpp
pContainer->CreateVideoElement(&pElement, VideoRenderElement_ACTIVE);
IActiveVideoRenderElement* pActive = dynamic_cast<IActiveVideoRenderElement*>(pElement);
pActive->SetPos(rect);
pActive->Show();
pActive->Start();
```

With a normal element, the app picks the subject. After a cast to `INormalVideoRenderElement*`, it binds the element to a participant, chooses a resolution, then positions and shows it.

```cpp
pContainer->CreateVideoElement(&pElement, VideoRenderElement_NORMAL);
INormalVideoRenderElement* pNormal = dynamic_cast<INormalVideoRenderElement*>(pElement);
pNormal->Subscribe(userId);
pNormal->SetResolution(VideoRenderResolution_360p);
pNormal->SetPos(rect);
pNormal->Show();
```

In both listings `pElement` is declared as `IVideoRenderElement* pElement = nullptr;`. The `rect` passed to `SetPos` follows one rule for video elements: it is a RECT measured relative to the container's client area. Screen coordinates are not used.